**Q: Once clinical-note-extract finishes pulling values from a note, is that the end of the job?**

A: Not for coded fields. At the close of Step 2 (Extract), the clinical-note-extract skill in Anthropic's anthropics/healthcare repository has Claude write the extraction by returning the record in the output shape defined in rules.md. That record holds one entry per schema variable, with each non-null value backed by verbatim text from the clinical note. The skill then proceeds to Step 3, code validation, for every field whose schema entry has `type: code`. Extraction therefore hands those fields on to a further check.